A predefined agent that never runs can still block session creation in Claude Managed Agents (beta). If the main agent lists it and its model lacks async tool support, a request with `async_tools` fails with a 400 reading `does not support async tools`. The API examines each listed predefined agent's model along with the main agent's model, and for the main agent it uses the model that results after configuration overrides. An advisor can't cause this failure, since its model isn't checked.